Graduate students in a robotics lab track simulator bugs on GitHub and paste issue text into a chat window by hand. One of them would rather have a Python-created agent that reaches GitHub itself and keeps the built-in tools too.

The MCP connector in Claude Managed Agents (beta) handles this. It declares GitHub's Model Context Protocol (MCP) server on the agent and pairs it with a toolset:

```python
agent = client.beta.agents.create(
    name="GitHub Assistant",
    model="claude-opus-5-6",
    mcp_servers=[
        {
            "type": "url",
            "name": "github",
            "url": "https://api.githubcopilot.com/mcp/",
        },
    ],
    tools=[
        {"type": "agent_toolset_20260401"},
        {"type": "mcp_toolset", "mcp_server_name": "github"},
    ],
)
```

Here `agent_toolset_20260401` is the built-in agent toolset, and the `mcp_toolset` entry refers to the server by the name `github`. The call carries no token, because credentials come from a vault at session creation. MCP tool calls need user approval under the default `always_ask` policy. On Amazon Bedrock, AgentCore Gateways replace the URL and the default policy differs.